**Two gaps that appear when a runner is asked to handle pending work**

Two things fail if you try to have Claude carry on past an unfinished tool while using the beta SDK tool runner. First, your tool function cannot answer with a result that marks the tool as still in progress. Second, when Claude calls the wait tool, the runner handles the call as it would any tool it doesn't know and replies with an error like `Error: Tool 'wait' not found`. Both pieces belong to the Messages API's async tools feature, which requires a hand-written loop.